**`permissionDecision: "ask"` with `updatedInput` in Claude Code**

When a PreToolUse hook, which runs before a tool call, returns `"ask"` alongside `updatedInput`, Claude Code shows the user the rewritten call and waits for approval. In a secret-redacting hook, the approved command then executes without the key. The alternative value `"allow"` also applies the rewrite, but it skips the approval prompt for every command the secret pattern matches.

```json
{
  "hookSpecificOutput": {
    "hookEventName": "PreToolUse",
    "permissionDecision": "ask",
    "updatedInput": {
      "command": "..."
    }
  }
}
```

Since `updatedInput` replaces the whole input object, unchanged fields must be included too.